A manufacturer's maintenance-manual search tool runs on Claude, and its network team keeps Azure vaults reachable only over private connections. They ask how Anthropic can reach a key in such a vault.

Customer-managed encryption keys (CMEK) with Azure Key Vault don't support private endpoints, so `publicNetworkAccess` must be `"Enabled"`. The team can still limit who connects. `networkAcls.defaultAction` may be `"Allow"`, or it may be `"Deny"` with Anthropic's outbound IP addresses listed in `ipRules`. This command shows the current values:

```bash
az keyvault show --name <your-vault-name> \
  --query "{pub:properties.publicNetworkAccess, net:properties.networkAcls.defaultAction, ipRules:properties.networkAcls.ipRules}"
```

Choosing `"Deny"` affects the team's own work as well. They must run their `az keyvault key` commands, such as the one that creates the key, from an address the vault allows.